**Q: I want to diff the httpx-aiohttp copy inside the Anthropic SDK for Python against upstream. How close should the match be, and what do I check it against?**

Expect a header on every file: Anthropic PBC added a provenance header to each one in 2026. Below it, `__init__.py` and `client.py` are byte-identical to the files in the upstream source distribution (sdist), and `transport.py` differs only by the modifications listed in the directory's NOTICE.md. That notice records these sha256 hashes for the sdist and the files in it:

```
httpx_aiohttp-0.2.0.tar.gz
  d4796b981f04734f1d1db9b4d9326ea16bc994f126460b93b69036262cd4a9d8
__init__.py (305 bytes)
  f1925ca049c372847b66b7842408ba7dd603751ccf07a3af97cc19e1f4a72aa5
client.py (1,805 bytes)
  c7f6cb750732322ef8bbc18ae129d74076e45b0245ebfb09ce2425d2b1461fa8
transport.py (7,109 bytes)
  d87ff5540bd66964700e29c1e69ca0c0cdef9780facf530c17050f22d564f93c
```

The three file hashes describe the upstream files as published, without Anthropic's header.